**Q: New to Claude Platform and confused by "task budget". Does each request get its own? And will it keep my overnight agent under ten minutes?**

No on the first question. A task budget is a single token allowance that every request in the agent loop draws from. The model sees it counting down and can pace its work accordingly, which makes it a good fit for unattended loops such as your overnight job.

It won't guarantee ten minutes. The budget counts tokens, so it limits elapsed seconds only indirectly. It is also a signal, meaning a count that the model can see and that nothing enforces, so it doesn't hold when a call stalls. For a firm limit in seconds, add a task timeout in your own code.